Renee administers Claude Code for an engineering group that reaches models through Amazon Bedrock. She notices short extra requests alongside the team's background work and wants to know where they come from and which model serves them.

One source is the row summaries in agent view, the research-preview screen opened with `claude agents`. Each end-of-turn summary and each mid-turn rewrite is one short request through the normal provider. It is billed and handled under the same data usage terms as the session itself.

On a third-party provider or gateway, summaries use the model set in `ANTHROPIC_DEFAULT_HAIKU_MODEL`, so Renee can choose the model by setting it. When it is unset, summaries use the provider's model for background tasks, whether the provider is Amazon Bedrock, Google Cloud's Agent Platform, Microsoft Foundry, or a gateway.